A value of `false` for `workflows.enabled` (environment variable `CMA_WORKFLOWS__ENABLED`) turns off dynamic workflows on a self-hosted Claude Managed Agents server, and it has two effects. Agents can no longer start workflow runs, which is what the key controls directly. Agents that have workflows also lose the ability to start sessions. The server's default is `true`, so neither effect appears until an operator changes the setting, and it is worth finding out which agents have workflows before making that change.